A pair-programming session that adds feature after feature can reach 150K input tokens, since the Claude API is stateless and an application that is not using a message thread resends the full history each time. At that default threshold the server can summarize the earlier context automatically, provided the request has enabled the beta feature called compaction. Supported models are Opus 4.6+, Sonnet 4.6+ and Fable / Mythos 5/5.1/5.2. After it triggers, later requests have to include the returned `compaction` block.